**Was it the agent, a teammate or a script?**

An IT administrator at a university sees that the lab-scheduling agent's note on opening hours changed overnight. Nobody in the team chat remembers touching it.

On Amazon Bedrock, the beta List Memory Versions endpoint for Managed Agents memory stores answers this through `created_by`, present on every memory version (the record of one change). It names one of five kinds of actor:

- `session_actor`: an agent's write through a memory tool.
- `person_actor`: a person who signed in through an identity provider, with `issuer` and `subject`.
- `role_actor`: an IAM role, with `arn` and `role_id`.
- An IAM user.
- `root_user_actor`: the root user of an AWS account, with `arn`.

Redacting a version doesn't change `created_by`, so the administrator can see the author even where the content is `null`.